**Must every company with a BAA spin up a fresh organization for Enterprise Frontier Safeguards? Legacy ZDR isn't something we have.**

A new organization is specified for companies with Legacy Zero Data Retention (ZDR). Without it, a company that has or needs a Business Associate Agreement (BAA) runs Enterprise Frontier Safeguards (EFS, in beta on Claude Platform) in an organization where no workspace holds protected health information (PHI). The test applies to every workspace in that organization, including those where EFS is off.

You still end up with two organizations. PHI workloads run in a separate one with HIPAA readiness turned on, and HIPAA readiness needs a BAA with Anthropic, so a company that doesn't yet have the agreement needs it before enabling that setting.